**Counting tokens for Claude models**

A token is the unit in which a language model measures text, and a tokenizer is the component that splits text into tokens. The Claude API offers a dedicated endpoint for measuring input: `count_tokens`, reached at `POST /v1/messages/count_tokens`. It is the accurate way to learn how many tokens a piece of text amounts to for a Claude model.

A count from this endpoint belongs to a particular model. For that reason, the request should name the same model ID that the application will later use for inference, meaning the call that generates a response. An application that runs on `claude-opus-5-6` counts with `claude-opus-5-6`.

In the Anthropic Python SDK, the text to be measured goes in as the content of a user message. The text can be any string, including the contents of a file:

```python
from anthropic import Anthropic

client = Anthropic()
resp = client.messages.count_tokens(
    model="claude-opus-5-6",
    messages=[{"role": "user", "content": open("CLAUDE.md").read()}],
)
print(resp.input_tokens)
```

Here `open("CLAUDE.md").read()` loads the file into a string, and the `model` argument fixes which model the count applies to. The response reports the number in a field named `input_tokens`, which Python code reads as the attribute `resp.input_tokens`.